**Troubleshooting: access and routing problems with Anthropic's Model Safety Bug Bounty Program**

The Model Safety Bug Bounty Program covers biological jailbreaks, which are techniques for eliciting policy-violating responses, against Anthropic's Constitutional Classifiers.

**I want to take part but have no invite.**
Participation starts with an application, which Anthropic reviews on a rolling basis. Accepted applicants get their invite via HackerOne, so look for it there.

**I don't have a HackerOne account.**
Create one before applying. Anthropic asks for this so that it can invite you directly on the platform.

**I was about to create my Claude Console account with my personal email address.**
Use your @wearehackerone.com email alias instead. The Program requires participants to create their Claude Console account with that alias.

**My jailbreak has nothing to do with biology.**
It is outside the Program, whose scope is limited to biological jailbreaks of the Constitutional Classifiers. Send it to Anthropic's Model Safety Disclosure Program, which takes jailbreaks on any other topic along with other model safety issues that the bounty does not cover.

**I noticed what looks like an XSS flaw in an Anthropic system.**
That is a technical vulnerability in Anthropic's information systems, and it goes through Anthropic's Responsible Disclosure Policy. The same route applies to SQL injection, directory traversal attacks, privilege escalation attacks, cross-site request forgery (CSRF) and misconfigurations. Submit the report under that policy and keep it out of the Model Safety Bug Bounty Program.